**Q: My director wants a delivery date. Can I turn the COCOMO number from `modernize-assess` into months of work?**

No. The `modernize-assess` command in Anthropic's code-modernization plugin for Claude Code computes the COCOMO index from KSLOC, the system's size in thousands of source lines of code:

```
2.94 × KSLOC^1.10
```

The command treats the result only as a relative size measure for ranking systems against each other. It is never a timeline or a cost, and the reason the command gives is that the index assumes human-team productivity. To keep it from being misread, the command tells Claude to label the column "index" and never to print person-months, a date or a duration.